**Renaming a group in a Claude Enterprise organization**

When an RBAC Group in a Claude Enterprise organization needs a different name, the Claude API handles the change with a single POST request that identifies the group by its ID:

```
POST /v1/organizations/rbac_groups/{rbac_group_id}
```

Check the group's source type first. If it is `"scim"`, an identity provider provisioned the group and the API cannot modify it. The endpoint that performs this rename is called Update RBAC Group, and organizations outside Claude Enterprise do not have access to it.